Aggregating a per-pod metric across all of its series, by max or sum in the query itself, avoids a specific trap. A consumer that picks the first entry in the series list can end up reading the final minutes of a pod that has died, so its capacity chart goes flat after each deploy and misses the live fleet. The rule "never index into the series list" comes from the correlation table of the fictional runner-infra example in Anthropic's anthropics/oncall-kit.